**Single accounts or whole organizations: telling the two IAM constraints apart**

Whether you can simply add addresses to a Google Cloud policy depends on what that policy lists. For the beta Enterprise Frontier Safeguards (EFS) customer-owned storage setup, no applicable constraint on the bucket's project can be skipped, and a policy change may need as long as 15 minutes to start working. If the constraint names whole organizations and nothing smaller, it's `constraints/iam.allowedPolicyMemberDomains`. If it takes individual accounts, add all the required ones; that constraint is `constraints/iam.managed.allowedPolicyMembers`.